`ParseJSON` and `MyJSONParser` illustrate how the Anthropic Java SDK names tools after classes that contain acronyms. All letters become lowercase, and two rules place underscores before uppercase letters:

- An uppercase letter that follows a lowercase letter gets one, so `ParseJSON` becomes `parse_json`.
- An uppercase letter that follows another uppercase letter and precedes a lowercase letter gets one, so the `P` in `MyJSONParser` starts a new word and the result is `my_json_parser`.

In every other position, including after a digit, the SDK adds no underscore.